Clear chains of responsibility among AI agents come from placing one supervisor above a set of specialists and letting it hand out the tasks. Some versions of this arrangement concentrate on delegating, some on deciding where a request is routed, and some on fully orchestrating how the agents interact, so it goes by several names: supervisory, orchestrator and router patterns. Anthropic's guide "Building Effective AI Agents" groups all of these hierarchical designs under the heading of centralized multi-agent systems.